**Why one `sources` entry is an array**

Code that parses a channel response from the beta Claude Tag API, available to Claude Enterprise organizations, meets two shapes in `sources`, the object naming each setting's origin:

```json
"instructions": [{ "type": "slack_default" }],
"reply_mode": { "type": "default" }
```

The second entry is a single object, and the first is an array. An array is used because the text of that setting is combined across the channel, workspace and Slack default levels, so several origins can contribute. The setting that works this way is `instructions`.